An indie game developer is building a multiplayer puzzle room and wants players to see each other on screens that hang inside the 3D scene, not in a separate call window. She uses Claude for planning and wonders whether any packaged guidance fits this.

The partner-built Zoom plugin in Anthropic's knowledge-work-plugins GitHub repository includes a Unity Video SDK skill, at `partner-built/zoom-plugin/skills/video-sdk/unity/`. The plugin is a Claude plugin for planning, building and debugging Zoom integrations. Its Unity skill names three purposes:

- integrating the Zoom Video SDK wrapper into Unity projects;
- building custom in-scene video interaction experiences;
- mapping session lifecycle and participant events into the Unity game loop and UI.

Her wall-mounted screens fall under the second purpose. Keeping the scene and interface in step with what participants do falls under the third. To use the skill, she installs the Zoom plugin directory as a local Claude plugin.